Two environment variables, `ELEVENLABS_API_KEY` and `ANTHROPIC_API_KEY`, hold the credentials for a voice assistant that uses ElevenLabs for speech and Claude for responses. The value of the first comes from elevenlabs.io/app/developers/api-keys, and the value of the second comes from console.anthropic.com/settings/keys. Running `cp .env.example .env` creates the file in which both are set. This is the configuration step of the ElevenLabs <> Claude cookbook in Anthropic's claude-cookbooks repository.